**When Claude can't reach a tool your team uses**

You may find that Claude has no access to your CRM, Google Drive, GitHub, or team calendar from a given channel. The fix is to ask whoever manages Claude Tag for that channel, since that person chooses and sets up the links between the channel and the team's tools. After a tool is linked, it behaves identically for each person who makes a request there. Claude Tag calls these links connections.